Secondary endpoints, safety, baseline characteristics and interim analyses each get their own subsection, numbered 9.4.3, 9.4.4, 9.4.5 and 9.4.6, under the heading Statistical Analyses (9.4) of a suggested protocol format for NIH-funded Phase 2 and 3 trials. That format applies to trials run under an FDA Investigational New Drug (IND) or Investigational Device Exemption (IDE) application. Anthropic keeps it as FDA-Clinical-Protocol-Template.md, in the assets of the clinical-trial-protocol skill in the anthropics/healthcare repository on GitHub.